**Dots or dashes in Claude model IDs? And does plain "Opus 5" need a zero after it?**

Dashes, and no zero. The aliases (short model IDs) of the current Claude API models write the version number with a hyphen where the friendly name has a dot, so Claude Opus 5.6 is `claude-opus-5-6` and Claude Haiku 4.5 is `claude-haiku-4-5`. Whole-number versions end at the major number, with no minor suffix:

- Claude Opus 5: `claude-opus-5`
- Claude Sonnet 5: `claude-sonnet-5`
- Claude Fable 5: `claude-fable-5`
- Claude Mythos 5 (verified organizations only): `claude-mythos-5`

The pattern helps you read IDs, but don't use it to guess or construct new ones. Incorrect IDs cause API errors, and the Models API can list the real ones.